Day 1 calendar events and Week 1 meeting invites for a new hire can be created automatically, provided a calendar connector is connected. Links to onboarding docs, team wikis and runbooks, along with a customized version of the team's existing onboarding checklist, require a knowledge base connector instead. Claude receives both sets of conditional instructions from `/onboarding`, the new-hire planning skill in the `human-resources` plugin of Anthropic's anthropics/knowledge-work-plugins repository on GitHub.